**An annotated `clear_tool_uses_20250919` edit, field by field**

The dictionary below is one entry in `context_management["edits"]`, passed to `client.beta.messages.create(...)` in the Claude API's Python SDK together with `betas=["context-management-2025-06-27"]`. It customizes tool result clearing, the beta context editing strategy that drops the oldest tool results from a growing conversation.

```python
{
    "type": "clear_tool_uses_20250919",
    "trigger": {"type": "input_tokens", "value": 30000},
    "keep": {"type": "tool_uses", "value": 3},
    "clear_at_least": {"type": "input_tokens", "value": 5000},
    "exclude_tools": ["web_search"],
}
```

- **`trigger`** is the threshold. Clearing begins once the prompt exceeds 30,000 input tokens, in place of the default of 100,000.
- **`keep`** says how many tool uses remain when clearing finishes, here the three most recent.
- **`clear_at_least`** is optional and puts a floor under each clearing, which is 5,000 tokens in this edit.
- **`exclude_tools`** lists tools by name that are left out of clearing. With `["web_search"]`, that tool's content stays while other tools' old results can go.

The floor exists because of prompt caching. A clearing invalidates cached prompt prefixes, and the application pays cache write costs every time it happens. Later requests can hit the freshly cached prefix, but a clearing that frees only a handful of tokens still triggers the rewrite. Requiring a minimum through `clear_at_least` makes the invalidation worth its price.

One exception applies regardless of these fields. With async tools, a call answered with `status: "running"` is never cleared, and neither are its results, even after the call ends.